The anthropics/claude-code-playground repository gets its new entries from Anthropic staff only. Those entries are not added in the public GitHub repository itself: staff create them in a private source repository. CONTRIBUTING.md states both points at the top of its part headed "For Anthropic staff", in the words "New entries are added by Anthropic staff only, in the private source repository".